A fleet-tracking company sets Workload Identity Federation environment variables on a test machine where a developer once logged in interactively. There, the `ant` CLI authenticates through federation, but a service on an older Anthropic Python SDK picks up the developer's login.

SDK version explains it. Current Anthropic SDKs resolve Claude API credentials in the same order as `ant`, leaving out the CLI's platform steps (Google Cloud, Claude Platform on AWS, Microsoft Foundry, Amazon Bedrock). In that order, federation comes before the active or default profile, the login stored on disk.

Three older SDK lines try the active profile before federation:

- Python before 2.0
- TypeScript before 1.0, which also tries a `default` profile ahead of federation
- PHP before 1.0

Upgrading the service to Python SDK 2.0 or later puts federation ahead of the active profile, as in `ant`.